**Q: Can Claude email a PDF to my client from Outlook?**

Not through the Microsoft 365 connector. None of its write tools support attachments, so sending, forwarding, and drafting all reject messages that have attachments.

Email without attachments works when your organization has enabled write tools. Three tools send mail, and each requires the `Mail.Send` permission:

- `outlook_send_mail` sends an email as you.
- `outlook_forward_mail` forwards an existing message.
- `outlook_send_draft` sends a draft that already exists.

Drafting isn't a workaround, because the attachment restriction covers drafts as well. Forwarding a message that carries the PDF is rejected for the same reason.